Mem0, the integration that gives Claude persistent memory across sessions, scopes the memories it holds. A scope is the unit that a memory belongs to, and Mem0's Claude marketplace listing names three of them: "Memories are scoped per user, agent, or session." A stored memory is therefore tied to a particular user, a particular agent or a particular session.